**My iOS app keeps one global object for the Zoom Contact Center conversation. That should be fine, since a user only ever has one engagement, shouldn't it?**

The Contact Center iOS runbook in the partner-built Zoom plugin (anthropics/knowledge-work-plugins) advises against that assumption. Its wording is "do not assume single engagement forever." It recommends tracking state by `engagementId`, the identifier of an engagement, and keeping service and channel state isolated for each active engagement. It also calls for handling context-switch events in a way that does not lose draft or chat workflow state, so a half-written message should survive a switch. One global object that is not keyed by `engagementId` does not follow this advice.